**Every morning I bounce between Slack, my task list and a metrics page trying to work out what needs me. Is there a Claude feature that's actually good for this?**

Cowork, the workspace in Claude that connects to your tools, is a good fit for a daily briefing. In Cowork, Claude is connected to your messaging, task tools and dashboards at the same time, and that lets it do three useful things. It reads whole conversation histories, it brings up discussions you were never part of, and it ties a metric to the threads behind it. The result is one briefing that gathers what matters from all of those places.